**There and back: Claude Opus 5.6 to Claude Opus 5.5 and back again**

Picture a Messages API conversation that runs on Claude Opus 5.6, moves to Claude Opus 5.5 for some turns, then returns. During the Claude Opus 5.5 turns, none of the Claude Opus 5.6 reasoning is available. Once Claude Opus 5.6 takes over again, its own thinking blocks become readable to it. The limit applies to every destination model, and neither a rollback nor a refusal fallback is exempt: reasoning carryover out of Claude Opus 5.6 doesn't exist.